**Q: For injecting shared content with the Zoom Video SDK on Linux, I assume every `sendShareFrame` overload takes a rotation. Am I right?**

Only one of the two does. On `IZoomVideoSDKShareSender`, the single-buffer overload takes `width`, `height` and `frameLength` with no rotation parameter. The overload with separate Y, U and V buffers adds `rotation`. You receive the sender through `IZoomVideoSDKShareSource`, the share source for injection, whose callbacks are `onShareSendStarted` and `onShareSendStopped`. These declarations come from the Linux API reference in the Zoom plugin for Claude (`anthropics/knowledge-work-plugins`):

```cpp
class IZoomVideoSDKShareSource {
public:
    virtual void onShareSendStarted(IZoomVideoSDKShareSender* pSender) = 0;
    virtual void onShareSendStopped() = 0;
};

class IZoomVideoSDKShareSender {
public:
    virtual ZoomVideoSDKErrors sendShareFrame(char* frameBuffer,
                                             int width, int height,
                                             int frameLength) = 0;
    virtual ZoomVideoSDKErrors sendShareFrame(char* yBuffer, char* uBuffer, char* vBuffer,
                                             int width, int height,
                                             int frameLength,
                                             int rotation) = 0;
};
```